The Compliance API turns on and starts recording activity when an Organization Admin accepts the terms for Enterprise Frontier Safeguards (EFS), which is in beta on Claude Platform. The change reaches your organization and any other eligible organization linked to your profile in the Verification Portal (portal.anthropic.com). An organization that is linked to the profile after you accept can get the Compliance API as well.